**The FHIR connector in Claude for Healthcare**

The FHIR connector in Anthropic's Claude for Healthcare plugin ships read-only by default. FHIR is the healthcare data standard it uses to reach an electronic health record (EHR) system. The connector also has write tools, but these require an explicit opt-in scope at login. The plugin's README warns about them directly: "do not point them at a production EHR." The warning is part of the notice that marks the whole plugin as experimental.